Food trucks in a small fleet run a Python menu-board writer over phone hotspots. When the hotspot is down, the developer wants the tool to give up on connecting almost at once, but a single short limit for everything is too blunt.

The Anthropic Python SDK accepts an `anthropic.Timeout` object in place of a float for the `timeout` argument. It holds separate values for reading, writing and connecting to the Claude API:

```python
import anthropic

client = anthropic.Anthropic(
    timeout=anthropic.Timeout(60.0, read=5.0, write=10.0, connect=2.0),
)
```

Here `connect=2.0` is the tightest of the limits, which is what a dead hotspot calls for.

The class must come from the right place. Since version 1.0, the SDK is built on `httpx2`, and `anthropic.Timeout` is `httpx2.Timeout`. An `httpx.Timeout` from the `httpx` package is rejected or fails at request time.